The alts-brief skill in Anthropic's Claude for Financial Advisors plugin tells Claude not to ask "should I start?" once the client and the grain are known, the grain being the entity level such as a household, IRA, trust or named account. Claude is to narrate what it is doing and proceed. The skill does have approval gates, but they are the format conversion at the end and the /compliance recommendation, not permission to begin the work.